Totals are available but finer breakdowns are not when token consumption is measured through an official OpenAI SDK connected to the Claude API. A test script can learn the size of the prompt, the size of the completion and the overall count from Anthropic's compatibility layer, using `usage.prompt_tokens`, `usage.completion_tokens` and `usage.total_tokens`, all with full support. If the script goes a level deeper, it finds nothing: the two fields ending in `_details`, namely `usage.completion_tokens_details` and `usage.prompt_tokens_details`, never contain data.